**Q: I'm new to health tech. Why would a primary care doctor need AI help just to read a chart? What problem is Elation Health's Clinical Insights solving?**

The problem is the administrative burden of chart review. Before each visit, a primary care clinician has to go through a dense, longitudinal patient chart, meaning a record that builds up over time. The clinician stitches together notes, labs, vitals, medications and problem lists to reconstruct the patient's health story. According to Anthropic's customer story on Elation Health, this preparation cuts into patient time, and for complex patients with multiple conditions managed over years it consumed time that could have gone to patient care. Clinical Insights, a feature in Elation's electronic health record, addresses that burden by helping clinicians search and summarize chart data.